**Q: Am I right that if our manifest doesn't set `entra_sso=1`, the Claude for Office add-in hits the bootstrap endpoint with no credentials of its own?**

You are right. Without `entra_sso=1` in the add-in manifest, the request to the bootstrap endpoint (the admin-hosted HTTPS handler that returns per-user config) has no `Authorization` header. From the add-in's side, the call is anonymous.

The bootstrap command in the claude-for-msft-365-install plugin says this is fine under one condition: the endpoint sits behind network isolation, mTLS or another auth layer that the add-in doesn't see. To receive the user's Entra token as `Authorization: Bearer <entra_token>` instead, set `entra_sso=1` and validate that JWT before trusting it.